Migration to Claude Platform on AWS needs no hard cutover. The old and new Anthropic organizations don't depend on each other, so both can handle requests at once while you shift workloads gradually until everything runs on the new one. Look at your rate limits before production traffic moves: a new organization is placed on the Start tier. If that is not enough, ask for higher limits in the Claude Console.